**Q: SSRF protection for the Claude Enterprise MCP tunnel proxy on Docker Compose. Which setting?**

Use `upstream.allowed_ips` in the proxy config, `config/mcp-proxy.yaml`. To protect against server-side request forgery (SSRF), set it to the narrowest IP ranges that cover the servers you route to. The reference config ships with this example:

```yaml
upstream:
  allowed_ips:
    - 10.0.0.0/8
```

Treat `10.0.0.0/8` as a value to edit. Look at every entry under `routes` in the same file, find the addresses of those servers, and list the smallest ranges that include them all. An authorization server that has a route counts as one of the servers to cover.